IDs carried in `anthropic-managed-agents-session-id`, `anthropic-managed-agents-agent-id`, and `anthropic-managed-agents-environment-id` come from your self-hosted Claude Managed Agents server, which sends these headers on model calls only when the Claude API is its inference provider. Such an ID contains neither a name nor any content. It does reveal one detail, the time at which your server created it. Anthropic can use the headers to attribute usage to a session, an agent, or an environment.